**I've been writing C++ for years and I'm skeptical of add-ons. What would the Clangd LSP plugin for Claude Code actually do for my project day to day?**

Its marketplace listing names three things for C/C++ projects: real-time error detection, code completion and automatic formatting. Errors are meant to be flagged as you work, completions are offered for your C and C++ code, and formatting is applied without you doing it by hand. These capabilities come from clangd, the official LLVM/Clang language server, which the Clangd LSP plugin connects to Claude Code. Those are the listing's claims about the plugin, and they depend on clangd being installed on your machine.